**A usage total on AWS that covers only some workspaces**

Suppose an organization on Claude Platform on AWS runs workspaces in two regions and its usage total includes only one set. That result is expected, because each call reports on the workspaces in the region of the endpoint that received it. Query every region's endpoint to see the full organization. An Admin API key is not the credential for these calls. They use the base URL and authentication of Claude Platform on AWS, and AWS IAM grants access to the beta Usage and Cost Analytics API through `ListAccountUsage` and `ListAccountCost`.